Access to a construction firm's calendar system is still days away, but the developer wants to see the site-meeting assistant reach its confirmation message today.

A stand-in result is enough to exercise Claude's tool use from end to end. Ring 1 of the Claude Platform tutorial "Build a tool-using agent" hardcodes the output of its `create_calendar_event` tool to keep the Python example self-contained:

```python
result = {"event_id": "evt_123", "status": "created"}
```

A real system would call its calendar API at this point, so nothing is actually booked until that line is replaced. The value goes back to Claude in a `tool_result` block, the container for a tool's output. For the tutorial's request, a 30-minute sync with alice@example.com and bob@example.com, the expected reply from `claude-opus-5-6` is: "I've scheduled your 30-minute sync with Alice and Bob for Monday, March 30 at 10am."